**I'd like to get the business pulse on a regular schedule. What's the difference between running it at the start of the week and at the end?**

The business-pulse skill in Anthropic's small-business plugin, which produces a one-page snapshot of a small business from its connected tools, is schedulable, and it comes with two presets. The preset you pick decides the shape of the output.

The Monday preset runs at the start of the week and produces a full, forward-looking pulse that covers what's coming and what needs attention.

The Friday preset runs at the end of the week and produces a recap. It looks back at what moved, what closed and what slipped.